Before a board meeting, a finance manager named Adaeze wants one picture showing how deferred revenue moved over the third quarter. Last time she spent an evening rearranging figures into a side table just so the stepped bars would draw properly.

Claude in Excel creates charts from a description and builds helper tables, the supporting ranges a chart draws from, when they are necessary. Adaeze types this into the sidebar:

```
Create a waterfall chart showing the Q3 deferred revenue rollforward—beginning balance, bookings, revenue recognized, adjustments, and ending balance.
```

Claude prepares any helper table it needs and builds the waterfall chart with those five elements. The first version may not be right, so she should check it. If it misses the mark, Claude will rebuild the chart.